An engineer at a freight-routing company is filling in an internal form before adopting a new Claude Platform capability. Two boxes are still empty: how mature the offering is, and which paperwork governs it. The capability is Enterprise Frontier Safeguards (EFS), the Zero Data Retention option for eligible organizations using Claude's most capable models.

For the first box, the answer is beta: EFS is a beta offering. For the second, EFS is available under the organization's agreement with Anthropic. Examples of such agreements are the Internal use only terms, the Commercial Terms of Service (https://www.anthropic.com/legal/commercial-terms), and the Service Specific Terms (https://www.anthropic.com/legal/service-specific-terms). The engineer records the beta status and lists the agreements that the freight company has with Anthropic.